A backend developer named Tobias finds an old integration failing. He looks up its Claude API key and sees that it passed its expiry date last week. His plan is to call the same endpoint he once used to revive a key that a colleague had switched off.

That plan won't work here. The Claude API's Enable API Key endpoint, `POST /v1/organizations/api_keys/{api_key_id}/enable`, exists to turn a disabled key back on and return it to `active` status. An expired key can't be turned back on, and neither can an archived one. Before Tobias scripts a call to this endpoint, he should check that the key is merely disabled. Even then there is one exception: a disabled Admin API key can be turned back on only in the Console.